A shared-calendar app keeps people logged in for long stretches, and its developer wants to confirm now and then that someone who logged in with a Claude account still has access. The first idea was to push everyone back through the login screen each morning.

Signing in with Claude, a Beta Service, offers a refresh for this. An app refreshes when it needs a current ID token, the signed JWT identifying the person. It needs a refresh token from a sign-in that included `offline_access`, and it sends a token request to `https://auth.claude.com/v1/oauth/token` with these parameters alongside its client authentication:

```
grant_type: refresh_token
refresh_token: <the stored refresh token>
```

An ID token comes back when the refresh's scopes include `openid`. Sign-in has refresh rules of its own, which replace those for billing connections, so logic written for Linked billing shouldn't be assumed to carry over.